**Q: I help colleagues set up Claude Code and I've collected three Code Mode messages I can't decode: one about not saving an answer, one about organization settings, and one mentioning HIPAA. What does each call for?**

All three are reasons printed after `Code Mode (experimental) isn't available`, meaning the session started without the experimental feature that lets Claude make tool calls from JavaScript.

- **`couldn't save your answer`**: make `~/.claude.json` writable, then start a new session.
- **`your organization's settings don't allow it`**: ask your administrator about the managed setting.
- **`it isn't offered yet to organizations under HIPAA`**: turn off Code Mode to stop seeing the line.

If a colleague isn't sure which reason applies, have them run `/status`, which shows it too.